**Q: I've got a little Node script, `server.js`, that acts as an MCP server, and it sits in my plugin folder. A separate config file feels like overkill. Can I just describe it in the Claude Code plugin manifest?**

Yes. Set `mcpServers` in `.claude-plugin/plugin.json` to an inline map, where each key is a server name and each value is that server's config:

```json
{
  "mcpServers": {
    "deploy-api": {
      "command": "node",
      "args": ["${CLAUDE_PLUGIN_ROOT}/server.js"]
    }
  }
}
```

This declares a server named `deploy-api` that runs `node` with the script as its argument, using the `${CLAUDE_PLUGIN_ROOT}` variable in the path. If the plugin root also has an `.mcp.json` file, Claude Code loads that first, and an inline server with the same name replaces the one defined there.